Claude Science, Anthropic's agentic research app, can send work to bigger hardware when a job needs it. From the same session, it dispatches the job to the lab's own GPU box, SSH host, SLURM cluster or serverless GPU account. SLURM is a job scheduler for clusters; Claude Science auto-detects it and writes the batch directives.